**Q: Can one call in Anthropic's Go SDK get me analytics for both connectors and plugins, or are they separate?**

Each has its own method, params type and item type in the Anthropic Go SDK (anthropic-sdk-go). For connectors, `client.Organization.Analytics.Connectors.List` accepts `anthropic.OrganizationAnalyticsConnectorListParams`, sends GET /v1/organizations/analytics/connectors, and returns pages of `anthropic.AnalyticsConnectorActivity`. For plugins, `client.Organization.Analytics.Plugins.List` accepts `anthropic.OrganizationAnalyticsPluginListParams`, sends GET /v1/organizations/analytics/plugins, and returns pages of `anthropic.AnalyticsPluginActivity`. In both cases the page type is `*pagination.PageCursor[...]`, returned with an `error`.

```go
// connectorQuery: anthropic.OrganizationAnalyticsConnectorListParams
connectors, err := client.Organization.Analytics.Connectors.List(ctx, connectorQuery)
if err != nil {
	return err
}

// pluginQuery: anthropic.OrganizationAnalyticsPluginListParams
plugins, err := client.Organization.Analytics.Plugins.List(ctx, pluginQuery)
```